Before trying a connector's file uploads in Claude Code, a developer can confirm that the MCP server answers an upload's first call with an upload request. The check is a hand-sent `tools/call` request carrying these six headers, where the last one repeats the tool name given as `name` in `params`:

```text
Authorization: Bearer TOKEN
Content-Type: application/json
Accept: application/json, text/event-stream
MCP-Protocol-Version: 2026-07-28
Mcp-Method: tools/call
Mcp-Name: save_to_folder
```

The request is sent from a terminal with curl. Claude's file transfers depend on `io.modelcontextprotocol/files`, an experimental extension in which breaking changes are expected.